"Standard lookup not available for [state/code]." is the short note meant to accompany a Social Studies lesson plan when the Learning Commons Knowledge Graph yields no standard. Generation is supposed to continue in that situation, with the lesson aligned to whichever state-specific standard from training knowledge is most relevant. The fallback is defined for Claude in `k12-lesson-plan-creation`, the lesson-planning skill of Anthropic's k12-teacher-skills repository.